**Q: We currently plan to have our backend call `sessions.create()` and send the first event each Friday for a weekly sales summary. Is that how recurring runs are meant to work in Claude Managed Agents?**

There is a built-in feature for this called a deployment. For a scheduled job, skip the per-session kickoff entirely and call `deployments.create()` with two things:

- `schedule`, which sets when the job fires.
- `initial_events`, the events that start each run.

Each time the schedule fires, the deployment creates the session autonomously. Your backend doesn't need to create a session or send `user.define_outcome` or `user.message` every Friday. Set up the agent, environment and credentials, then create the deployment for the weekly summary.